Timing causes both of the surprises that streaming clients meet when the Claude API swaps models after a refusal. By the time a mid-stream switch happens, `message_start` has gone out with the requested model's name, so the model has to come from the last `fallback` block's `to.model`. When the refusal lands during an open tool-use block, no automatic retry follows, and the developer retries and redeems the fallback credit. These behaviors apply to server-side fallback, which is in beta.